**Our MCP client has always shown a resource template's `name` in the picker. That's the display label, right?**

Only as a fallback. Past Model Context Protocol (MCP) specs did use `name` as a display name, but in schema version 2026-07-28 the required `name` of a `ResourceTemplate` is intended for programmatic or logical use. The field meant for UI and end-user contexts is the optional `title`, which is optimized to be human-readable and understandable even to people who don't know the domain's terminology. Your picker should show `title` when the server supplies it and use `name` when `title` is absent. For this template, display "📁 Project Files":

```json
{
  "uriTemplate": "file:///{path}",
  "name": "Project Files",
  "title": "📁 Project Files"
}
```